**Which Cargo feature covers organization administration?**

*Starting a small Rust binary that registers our S3 bucket with Anthropic.*

The feature is `admin`. It turns on the Admin API methods in the Anthropic Rust SDK:

```bash
cargo add anthropic --features admin
```

You need those methods for tasks such as registering a bucket for Enterprise Frontier Safeguards (EFS, in beta) customer-owned storage, which keeps a workspace's Sealed Safety Data in a bucket in your own cloud account. Once the feature is enabled, set `ANTHROPIC_AUTH_TOKEN` to an access token with the `org:admin` scope, from an account that has the admin role, and unset `ANTHROPIC_API_KEY`. If the API refuses a request, call `error_code()` on the API error, since the Rust error's text doesn't hold the response body.